Where do you look when a freshly created pod of your Claude Enterprise MCP tunnel has trouble starting on Helm? New pods record their startup errors in the `check` container, so read that container's log. For errors from the tunnel's proxy, for example `no route for host`, the place to read is the proxy's log. Whichever setting the fix leads you to edit, you still have to apply that edit to the install.